**SCIM group sync in Claude Enterprise: which groups to push**

SCIM group sync pulls groups from an identity provider (IdP) into Claude Enterprise. It works best with a limited selection: in the IdP, push only the groups actually intended for role-based access control (RBAC) or for spend limits. Syncing every IdP group can slow page loads in the Groups section of Organization settings.